**I'm joining domain claim events on `domain_claim_id`. The `domain_claim_initiated` activity has that field too, right?**

It doesn't. In the Compliance API feed (`GET /v1/compliance/activities`), `domain_claim_initiated` records that a domain capture claim was initiated over personal accounts on verified domains, and its schema lists just six fields: `type`, `actor`, `id`, `created_at`, `organization_id` and `organization_uuid`. There is no `domain_claim_id` among them.

The assumption is understandable, because two related activities do carry that field: `domain_claim_cancelled` and `domain_claim_deadline_updated` both identify the claim with a value such as "dclm_01Ab...". A join on `domain_claim_id` works between those two types, but the initiation record gives you only the actor, the creation time and the organization.